**Q: Auditing an inherited system prompt for Claude Opus 5. Do all the old habits cause the same kind of damage?**

No. In Anthropic's August 2026 evaluation on 44 support tickets, the removals on Claude Opus 5 fell into two groups.

Two of them lowered spend. Deleting "verify twice" cut the cost per ticket by a third, and deleting "be maximally thorough" cut it almost as much.

Three of them raised accuracy, each restoring 7 to 11 points: the retired thinking setting, the contradictory rules, and the hand-rolled scratchpad (a reasoning area defined in the prompt itself).

Each pattern was tested separately, added alone to the same clean prompt, so the figures describe individual removals rather than a combined effect.